Because executives are busy, a briefing meant for them should open with its conclusion and lead with what matters. That reasoning is the BLUF principle, an abbreviation of Bottom Line Up Front. It is the principle on which the executive-briefing skill, found in the research agent of Anthropic's claude-agent-sdk-demos repository, builds the briefings it produces from research findings.